Reconnecting to an existing Claude Managed Agents session (beta) without missing events combines a new stream with the event history, in this order:

1. Open a new stream.
2. List the full event history and use it to seed a set of seen event IDs.
3. Tail the live stream, skipping every event that the history list already returned.

The history supplies what was emitted before the new stream opened.